User-defined tools in the Claude API each need a name, a description and an input schema. Letting Claude operate your application's browser takes less: a single object in `tools`, with the `name` field left out and no beta header on the request. Individual actions such as `navigate` and `left_click` aren't listed as separate entries, because they are members of one toolset. The object to add is `{"type": "browser_toolset_20260801"}`, which declares the browser use tool. Managed Agents doesn't support this tool.